**Briefing: Zoom Webhooks and Recording Downloads**

**Scope.** This briefing covers two topics from the rest-api skill of the Zoom plugin, a partner-built Claude plugin in Anthropic's knowledge-work-plugins GitHub repository. The skill records what developers commonly ask on forums about each topic and the pattern Claude should follow in answering.

**Webhooks: what is asked.** A webhook delivers event notifications to an application. According to the skill, forum questions about Zoom webhooks cluster around three things: verification, whether CRC or event verification; which event shows that a user actually joined; and how to restrict events to subsets of users.

**Webhooks: how to answer.** The skill recommends an event-driven architecture over polling, so that the integration responds to events as they arrive and does not query the API repeatedly. Claude is also told to show the signature and verification steps and to point out the typical pitfalls.

**Recordings and transcripts: what is asked.** The skill lists downloading recordings, where the difficulties are `download_url` authentication and redirects. It also lists bulk downloads across an account or across users, and questions about getting transcripts and about transcription availability.

**Recordings: how to answer.** Two pieces of advice apply. Downloads should be triggered by webhooks. The download request should follow redirects and keep its auth headers while doing so.

**Where the topics meet.** The recording advice applies the webhook advice: the preference for events over polling is the same one behind using a webhook to start a download.